**I corrected Claude Code about something last week and it seemed to remember today. Where is that kept, and what goes in it?**

That sounds like auto memory, the notes Claude saves across sessions, which Claude Code keeps under `~/.claude/projects/` in your home directory. The notes cover your role and preferences, corrections you give Claude, project decisions, and where to find information outside the project.

Each project gets its own memory directory, keyed by the repository path. While auto memory is on, the current project's `memory/MEMORY.md` index loads at session start, and the topic files it lists are read on demand.